A two-person startup has a working meeting poll app and has already handled headers, certificates and sign-in. The founder asks what quality work remains and what the very last step toward release is.

Beyond its security items, the App Publishing Checklist in the Zoom plugin's in-meeting apps guide, found in anthropics/knowledge-work-plugins, asks for three more things. Every SDK call needs error handling, which for this app means calls such as `zoomSdk.config` and `zoomSdk.getMeetingContext` from `@zoom/appssdk`. The app needs a browser preview fallback UI. It also has to be tested on multiple screen sizes. The final item on the checklist is "Submit to Zoom Marketplace", so the founder works through the other boxes and then submits the app there.